Durable contact organization in Mailchimp, as opposed to a one-off target list, is the need that one skill in Mailchimp Skills – Automations.app is meant for. Whether the job is a new setup or a consolidation, it produces a design for audiences, tags, groups and merge fields. The Claude marketplace listing for the plugin calls this skill `mailchimp-audience-architecture`.